An engineer inherits a grant-proposal drafting tool whose cost model lists $15 for input and $75 for output, and wonders which models those numbers describe. They match Anthropic's listed prices for Claude Opus 4.1 and Claude Opus 4: $15 / MTok base input and $75 / MTok output, where MTok is a million tokens.

The prompt cache rates for these two models are $18.75 / MTok for writing a prompt prefix to the 5-minute cache, $30 / MTok for the 1-hour cache, and $1.50 / MTok for cache hits. Both models are retired with exceptions. Opus 4.1 remains on Claude Models on Google Cloud (Google managed) and Bedrock, and Opus 4 remains on the Google managed offering. If the tool moves to Claude Opus 4.5 on the Claude API, the entries become $5 input and $25 output, a third as much.